`ask` on a connector tool makes Claude Desktop show an approval prompt. In third-party (3P) deployments, v5.11492.0 (2026-11-12) changed this for connectors that the app itself connects to: in Auto and bypass modes, the prompt appeared whether the policy named the connector by name or by URL. In an unattended scheduled run, such a tool does not run unless a person approves it.